**Q: I'm pretty new to Claude Code. I had it read an enormous file, and now I keep getting "Autocompact is thrashing". How do I get going again?**

The error means automatic compaction worked, but the context refilled to its limit immediately, several times running. A large file or tool output is one cause. You can recover in these ways:

- Ask Claude to read the file in smaller pieces, such as one function or a line range, instead of all of it.
- Run `/compact` with a focus that leaves out the large output:

```text
/compact keep only the plan and the diff
```

- Hand the large-file work to a subagent, which runs in a separate context window.
- Run `/clear` if you no longer need the earlier conversation.